# Worked example: reviewing a draft written with Claude

An analyst has used Claude to draft a briefing in a field she knows only partly. Before sending it, she draws on four items from Claude Academy's AI Fluency collection.

**Deciding how to check.** She reads "Anthropic Education Report: How people check Claude's work", for which 129 Claude Academy participants were asked what discernment looks like when they work with Claude. The report found that checking usually means verifying the work against something external. It also named lack of domain expertise as the biggest barrier, which describes her position, and found that errors caught too late spur new discernment habits. She decides to compare the draft's claims with outside references now.

**Asking where each claim came from.** "How context affects Claude's performance and cost" gives her a sorting rule: anything Claude knows about the world is either part of the current context or was baked into the model during training. She marks which statements trace back to material she supplied and which do not. The same item covers unexpected token use and the cost and quality tradeoff.

**Looking for known failure modes.** For tactics to spot hallucination she uses "Why do AI models hallucinate?". Because Claude had agreed with her own thesis, she consults "What is sycophancy in AI models?" for when sycophancy is more likely and how to steer AI towards truth. "Why does bias exist in AI models?" supplies tactics for spotting bias.

**Disclosing the AI's role.** Finally she follows "Writing an AI diligence statement", which teaches how to create a transparent, specific disclosure of AI use in one's work, and attaches her statement to the briefing.